Priyanka volunteers as the social media lead for an animal shelter. She likes the idea of asking an assistant to post and tidy comments for her, but she worries that a loosely worded request could delete a post or publish a draft before she has seen it.

The listing for Windsor.ai for Social Media, a Claude marketplace connector for organic social accounts, addresses that worry. It says: "Claude asks you to confirm each change before it runs." The statement introduces the whole list of changes the connector can make, which includes publishing Instagram posts, editing or deleting Facebook Pages posts, hiding TikTok comments, uploading YouTube videos and updating Google Business Profile hours. If Priyanka asks to delete an outdated adoption post on Instagram, then according to the listing Claude asks for her confirmation before the deletion runs.